**Q: I'm an admin for Claude Tag. Can I cap spending on a private Slack channel, or is that only possible for public ones?**

Private channels can have a limit too. The Claude Code 2.1.286 release (September 30, 2026) added an Add channel button to Claude Tag's spend limits page in admin settings. With it, a spend limit could be set on any channel, including a private one.

You identify the channel in one of two ways: by its channel ID or by its Slack link. Open the spend limits page in admin settings, choose Add channel, supply either the ID or the link, and set the limit for that channel.